**Project settings** is where you configure a Claude project, the ongoing conversation in which Claude starts a thread for each task (public beta on Pro, Max, Ultra, Team, and Enterprise). It is available at claude.ai/code and in the desktop app; `settings.json` isn't used for it. Open it from **Settings** in the project's sidebar menu, or click the gear in the project header. Changes save as you make them. A text field you're editing, such as the goal or instructions, displays **Save changes** and **Discard** until you leave the field.